Anthropic's Terraform provider brings Claude Platform resources under Terraform management, so they are described in code. It has two groups of resources: organization resources, and Claude Managed Agents resources such as agents and environments. An edit to any of them follows the workflow already used for other infrastructure, in which the change is reviewed, planned and then applied. The provider is in beta, and its resource types and arguments can still change during that period.